**Q: Is the groundcover plugin for Claude just a single connector and nothing else?**

No, it contains three items. One of them is the connector, which is itself named groundcover and connects to `mcp.groundcover.com`. The plugin's page in the Claude plugin marketplace on claude.com also lists two further components under "What's included." The component called `discovery` finds groundcover fields, values, entities, metrics and signal shape before a precise read-only query gets written. The component called `gcql-advanced` composes non-simple gcQL queries for groundcover's read-only public query tools. Together the connector and these two components make up a plugin meant for investigating production issues with authorized groundcover observability data.